**Newbie question: before pointing existing chats at Claude Fable 5.2, do I need to delete the old thinking blocks?**

Usually not. Claude Fable 5.2 and Claude Mythos 5.2 read each other's thinking blocks, plus those from Claude Fable 5.1, Claude Mythos 5.1, Claude Fable 5, Claude Mythos 5, Claude Opus 5.5, Claude Opus 5, Claude Sonnet 5.5, Claude Haiku 5.5 and earlier Opus, Sonnet and Haiku models. A move from any of these is an upgrade: the reasoning is kept, and `input_transformations`, the response field that reports dropped blocks, comes back as `[]`. Claude Opus 5.6 and Claude Sonnet 5.6 are the exceptions, since neither 5.2 model reads their blocks. Send the history unedited, because both 5.2 models check it on every account.